The code `cmek_not_ruled_out` in the Claude Tag API (beta, limited to Claude Enterprise organizations) has status `400` and covers three situations. The organization uses customer-managed encryption keys (CMEK), it is approved for CMEK, or its setup is one in which Anthropic can't rule CMEK out. The refused changes match those for `cmek_operation_unsupported`: adding repositories or plugins, and adding or updating credentials or domain entries. Ask the Anthropic account team what can be changed.